A platform lead at a logistics company maintains several Model Context Protocol (MCP) servers. When one of them rejects an unauthenticated request, its 401 Unauthorized response tells the client where to find its authorization details. A colleague mentions an accepted proposal about that discovery step, and she wonders whether she must rewrite everything.

The proposal was SEP-985, "Align OAuth 2.0 Protected Resource Metadata with RFC 9728", a Standards Track MCP proposal created on 2025-07-16. It described itself as fully backward-compatible. It kept the `WWW-Authenticate` header that her servers send and added a fallback at `/.well-known/oauth-protected-resource`, without removing existing capabilities.

SEP-985 reached Final status, so it is a historical record of the design as accepted and does not reflect later protocol changes. For the requirements that bind her servers today, she should read the current MCP specification and its changelog.